`client.beta.sessions.archive()` has two preconditions in Claude Managed Agents, and `sessions.delete()` shares them. First, `sessions.retrieve()` must no longer report the session's `status` as `running`. Second, no workflow run may still be open. Passing the first check does not imply passing the second: with a run open, either call might return a 400 even though the session is `idle`. An archive that does succeed while a run is open ends that run.